**Briefing: what the anthropics/life-sciences repository carries after its refocus on skills**

*Summary.* The GitHub repository anthropics/life-sciences, home of the Life Sciences Marketplace for Claude Code, has been refocused on skills. Its README defines skills as domain-specific workflows that extend Claude's expertise, and the marketplace now exists to provide them for life sciences research.

*What is available.* The marketplace lists four skills:

- Clinical Trial Protocol
- Scientific Problem Selection
- Clinical Trial Forecast
- Binder Gauntlet

*What was dropped: connectors.* As a result of the refocus, the repository no longer carries MCP connector plugins. This affects people who installed one earlier, because such a plugin will no longer update from this marketplace. The earlier versions were not erased, and they can still be found in the repository's git history.

*What was dropped: skills.* Some skills did not survive the change either. Four were taken out of the marketplace:

- `instrument-data-to-allotrope`
- `nextflow-development`
- `scvi-tools`
- `single-cell-rna-qc`

*How to read the two lists.* Each list has four entries, and no name appears on both. A person looking for `scvi-tools` or `nextflow-development` will find those names only under the README's "Removed Plugins" heading, while a person looking for Binder Gauntlet or Clinical Trial Forecast will find them under "Available Skills."